A tax preparer wants to summarize a client's USDC activity on Ethereum and assumes that typing the ticker symbol will be enough to identify the token.

In a TRES Finance rollup rule, which aggregates repetitive sub-transactions per day or month, `assetId` is the asset key and not the symbol. The key is formed as `<platform_lowercase>_<identifier>`. Native tokens have keys such as `ethereum_native`, `base_native` and `solana_native`. An ERC-20 token uses its address, so USDC on Ethereum is `ethereum_0xa0b86991c6218b36c1d19d4a2e9eb0ce3606eb48`.

In the tres-rollup-rules skill of the TRES Finance plugin for Claude Code, the earlier analysis (Step 2a) already returns these keys in its `groupKey`. Otherwise they can be looked up with `key_In`:

```graphql
query AssetKeys { asset(key_In: ["ethereum_native"]) { results { key identifier platform symbol name parentPlatform } } }
```